Aisha shipped a fix to her weather-data connector this morning and keeps refreshing its numbers in the Claude developer portal, but nothing moves. She also notices that one rarely used tool and one Claude product have no rows at all.

Both symptoms are expected. Metrics for servers published in the Claude directory are in beta, are computed daily from directory usage, and can lag by up to 24 hours, so this morning's fix may not show until tomorrow. Low-volume data is also omitted:

- time windows with fewer than 5 calls
- per-tool rows with fewer than 5 calls
- per-product rows with fewer than 50 calls

A tool called three times, or a product that sent 30 calls, won't get a row on the **Overview** or **Usage** tab. A missing row doesn't prove zero use.